A radio station's segment-intro writer makes two calls per story: one measures how long the source article is, and the next asks Claude for the intro. Drafting a test plan for access failures, the developer writes a single case named "messages permission missing" and assumes it covers both.

The plan needs two cases, because Claude Models on Google Cloud (Anthropic managed) gives each Messages route its own IAM permission:

| Route | Permission |
| --- | --- |
| `POST /v1/messages/count_tokens` | `messages.countTokens` |
| `POST /v1/messages` | `messages.create` |

A caller that lacks the permission for a route gets HTTP 403 from Google Cloud.

Among the predefined roles, the two permissions travel together. Claude Admin (`roles/claude.admin`) and Claude User (`roles/claude.user`) include both, while Claude Viewer (`roles/claude.viewer`) includes neither. Running the tests as a viewer produces a refusal on each route, and the production service gets `roles/claude.user`.